**Design note: nightly drift monitoring for a Claude application**

**Problem.** Quality can slip after launch in two ways. Prompt edits can break answers that were correct, and running the eval on each edit before it ships covers that. Real inputs also change until they stop resembling the tested ones, and the eval's full suite of cases cannot see this, because it holds only the inputs available when it was built. If a new client sends a format that no case covers, CI stays green while answers get worse. This gradual loss of accuracy is called drift.

**Sampling.** Each night, pick out between 1 and 5% of live traffic, meaning the real requests that the app handles.

**Grading.** Live requests have no expected answers, so an LLM judge grades them. The judge is a second model that scores each answer against a rubric of written rules. It uses three things only: the input, Claude's answer and the rubric. A person still reads a few answers now and then, because a judge also needs checking.

**Alerting.** The job compares the night's score with the trailing baseline, which is the average of recent nights. It alerts only when the score is more than two standard deviations below that baseline, a larger change than a normal night produces.

**Feedback.** Every answer that the judge marks incorrect becomes a new eval case. Someone writes the expected answer and adds the case to the full suite, since cases drawn from real failures keep the suite close to real use.

**Tuning.** Both numbers, the 1 to 5% sample and the two standard deviations, are starting points to adjust for the application's own traffic.